Calendars and assets have their own home in Anthropic's Small Business plugin: the `social-content-engine` skill. An owner who wants them will not find them in the sales brief, which is deliberately limited to strategy. That brief says which products to push, which offers to make and which products to hold, and it stops there. The skill that writes this strategy-only document is content-strategy.